**Q: What kinds of material can Claude pull from Oak? Just lesson plans?**

It is more varied than that. Oak National Academy's Claude connector listing names six kinds of content among what Claude can draw on:

- keywords
- common misconceptions
- prior knowledge requirements
- high-quality explanations
- quiz questions
- cross-phase topics

The list ends with "and more," so it is not exhaustive. These items belong to Oak's curricula and teaching resources for England's national curriculum, which span 17 subjects and Key Stages 1 to 4. A teacher preparing a topic could, for instance, ask Claude about the misconceptions pupils commonly hold and the prior knowledge they need. Oak notes that Claude will not always draw on its content.